The Chat Migration endpoints of Zoom Team Chat number six, and each requires an admin-only granular OAuth scope. Two are read scopes: `team_chat:read:migrated_channels:admin` gets migrated Zoom channel IDs and `team_chat:read:migrated_users:admin` gets migrated Zoom user IDs. Four are write scopes: `team_chat:write:migrate_a_chat_channel:admin`, `team_chat:write:migrate_channel_members:admin`, `team_chat:write:migrate_chat_messages:admin` and `team_chat:write:migrate_chat_message_reactions:admin`. The Zoom plugin in Anthropic's `knowledge-work-plugins` repository lists them in `granular-scopes.md`, with no plain variants.